**Making tool calls async: the four changes**

Making tool calls async on the Claude API, with a model that supports async tools, means four changes to your tool loop:

1. Declare the wait tool in `tools`, so that Claude has a way to wait.
2. Answer a slow custom tool call with a running result, a `tool_result` with `"status": "running"`.
3. Answer the calls that Claude makes to `wait`.
4. Send the tool's output when it's ready as a late result, a further `tool_result` for the same call.